**Citations and zero data retention on the Claude API**

*ZDR plus citations: allowed?*

Allowed, with one condition. The citations feature of the Claude API, which has Claude return the exact passages of your documents that support its claims, is eligible for zero data retention (ZDR). The condition concerns the model: restrictions apply to the models that Anthropic designates as Covered Models. Eligibility of the feature therefore doesn't settle the question for every model that supports citations. Check whether the model you plan to call is a Covered Model and which restrictions apply to it before you count on ZDR for those requests.